# Code review: a chat-bridge channel constructor for Claude Code

The change adds a two-way channel, an MCP server that pushes chat messages into a Claude Code session and lets Claude answer (research preview). It is written in TypeScript with `@modelcontextprotocol/sdk`.

```ts
const mcp = new Server(
  { name: 'your-channel', version: '0.0.1' },
  { capabilities: { experimental: { 'claude/channel/permission': false } } },
)
```

**Blocking: the channel key is missing.** `capabilities.experimental['claude/channel']` is required and is always `{}`. Its presence is what registers the notification listener.

**Blocking: no tool capability.** A two-way channel sets `capabilities.tools` to `{}`. Leaving it out is how a one-way channel is declared.

**Suggestion: delete the permission key.** Setting `claude/channel/permission` to `{}` would have Claude Code forward tool approval prompts here for remote approval or denial. We want to opt out, which either `false` or omission does. Before v2.1.234, however, Claude Code treated `false` as declared, so omitting the key is the choice that avoids that behavior.

**Suggestion: add `instructions`.** The string is recommended, and Claude Code hands it to Claude as context when the server connects. It should cover which events to expect, what the `<channel>` tag attributes mean, whether to reply, and which tool and attribute (such as `chat_id`) to use.

Revised version:

```ts
import { Server } from '@modelcontextprotocol/sdk/server/index.js'

const mcp = new Server(
  { name: 'your-channel', version: '0.0.1' },
  {
    capabilities: {
      experimental: { 'claude/channel': {} },
      tools: {},
    },
    instructions: 'Messages arrive as <channel source="your-channel" chat_id="...">. Reply with the reply tool and pass chat_id back.',
  },
)
```

The two `experimental` keys are the channel-specific additions, while `instructions` and `tools` are standard MCP.